**Has anyone in machine learning said how much time Claude Code saves them? I'd like a concrete workflow with a number attached.**

One example comes from Anton Biryukov, a Staff Software Engineer quoted on Anthropic's Claude Code product page. He said he can write EDA (exploratory data analysis) code in a notebook, which covers pulling data, training a model and evaluating it with basic metrics, and then ask Claude to convert that into a Metaflow pipeline. His estimate of the benefit was: "This process saves 1-2 days of routine (and often boring!) work per model." The figure is his own account of his workflow, given as a customer testimonial.